**Q: Which screenshot sizes hurt Claude's clicking, at the large end and at the small end?**

Anthropic's May 13, 2026 computer and browser use guide, covering the Claude 4.6 family (Opus 4.6, Sonnet 4.6, Haiku 4.5) and Opus 4.7, warns about both extremes. At the large end, avoid sending unscaled screenshots at native resolution. Anthropic calls this the most common cause of poor click accuracy, with one exception: captures that already happen to fall below the API's resolution limits. At the small end, avoid very low resolutions, meaning anything below 960x540. Such images lose too much detail for the model to accurately identify small UI elements.